`UnsupportedProtocolVersionError` (code -32022) must include `data` in its `error` object under Model Context Protocol (MCP) specification version 2026-07-28. The shape is `{ supported: string[]; requested: string }`. The `supported` array lists the protocol versions that the server supports, and the `requested` string gives the version that the client asked for.

```json
{
  "jsonrpc": "2.0",
  "id": 1,
  "error": {
    "code": -32022,
    "message": "Unsupported protocol version",
    "data": {
      "supported": [
        "2026-07-28",
        "2025-11-25"
      ],
      "requested": "1900-01-01"
    }
  }
}
```